Dana's preferred fixture design beat the alternatives by a wide margin. She is tempted to drop the part of the write-up about what could still go wrong, since a clean recommendation looks more convincing.

The trade-study-report skill in Claude for Manufacturing does not allow that omission. Residual risks, meaning what the recommended option still carries even after winning, are a mandatory part of its decision memo. The skill's reason is that "Every design has open risk, including the winner." A memo that recommends an option and lists no risks reads as though the analysis found none, and the skill calls that a stronger claim than any real trade study supports. Dana's memo therefore keeps the Residual risks section and names what is still unresolved about the fixture, however large the margin was.